Cargo's `add` command with `--features admin` is how a project gets Admin API methods from the Anthropic Rust SDK:

```bash
cargo add anthropic --features admin
```

A Rust program needs those methods to send setup requests for customer-owned storage on Google Cloud Storage, which keeps a workspace's Sealed Safety Data in your own bucket under Enterprise Frontier Safeguards (beta). The requests also need an `org:admin` access token in `ANTHROPIC_AUTH_TOKEN`, with `ANTHROPIC_API_KEY` unset.